**Making Claude's pixel coordinates match your image**

Suppose you upload an oversized chart to the Claude API and a tool call returns pixel positions. Those positions describe the downscaled version Claude saw, not the file on your side. The fix is to perform the identical resize client-side before uploading, so that every coordinate maps 1:1 onto the image you hold. In the Claude Cookbook's Python zoom tool, that job belongs to `prepare_image()`. It computes the target with `resized_size(image.width, image.height)` (the size Claude would scale to), skips the work when the size already matches, and otherwise calls `image.resize(target, PILImage.Resampling.LANCZOS)`.

```python
view = prepare_image(chart_image)
print(f"Original size: {chart_image.size}, size Claude sees: {view.size}")
```